**Is RSA 4096 mandatory for MCP tunnel certificates?**

*The auto-generated server cert is RSA 4096-bit, so I assumed that's the minimum. Our PKI issues RSA 2048 and ECDSA.*

RSA 4096-bit is what the setup component uses for the server certificate, and the minimum is lower. For MCP tunnels on Claude Platform (research preview), the same baseline applies to the CA certificate and the server certificate when you issue them from your own PKI:

- The key is RSA of at least 2048 bits, or ECDSA of at least P-256.
- The signature uses SHA-256 or something stronger.
- The certificate is inside its validity period.

Your RSA 2048 certificates meet the key rule, and so do ECDSA ones at P-256 or above.